Two things stay the same when a customer switches the Claude organization that your app bills: their user profile and the scope. Reuse both in the new approval, which a person grants for the other organization. Before that approval, the old link must be gone, whether you unlinked the customer or they removed your app on their Linked platforms page. What changes is your stored data. In Linked billing, part of the Claude Platform OAuth beta, the move is complete once you've stored the fresh `connection_id` and any OAuth tokens you use, and the profile reads **Linked** again.